Signing in to other apps with Claude, a beta feature, passes a short list of details to the app when a user on a Team or Enterprise plan signs in with their Claude account. The app gets an ID, along with when and how the user last logged in to Claude. The user's name and email address are also passed along, but only if the app asks for them.